The marketing team at a retailer wants to start a second project with Acme Corp, a supplier the company already uses, and asks commercial counsel whether fresh paperwork is required. To answer, counsel needs to see what has been signed. In Anthropic's Legal Productivity Plugin, `/vendor-check [vendor name]` checks the status of existing agreements with a vendor across the systems connected to the plugin:

```
/vendor-check Acme Corp
```

The report covers existing NDAs (non-disclosure agreements), MSAs (master services agreements) and DPAs (data processing agreements), together with expiration dates and key terms. With those in view, counsel can tell marketing whether a new NDA is needed or whether the work can proceed under existing terms. The plugin does not provide legal advice, so a licensed attorney should review the result before anyone relies on it for a legal decision.